# The triage prompt in Claude Code Action's solutions guide

A workflow built on Claude Code Action, the GitHub action that runs Claude Code on issues and pull requests, gives Claude its instructions through a `prompt` input. The issue triage example in `docs/solutions.md` of `anthropics/claude-code-action` keeps the context at the top of that prompt to two values, the repository name and the issue's number:

```yaml
prompt: |
  REPO: ${{ github.repository }}
  ISSUE NUMBER: ${{ github.event.issue.number }}

  Read this new issue with `./scripts/gh.sh issue view`, then:
  1. Determine if it's a bug report, feature request, or question
  2. Assess priority (critical, high, medium, low)
  3. Suggest appropriate labels
  4. Check if it duplicates existing issues
```

The issue's title and body are absent on purpose. The guide states the reason directly: "Claude reads the issue itself. The prompt only has its number, because anyone who can open an issue controls its title and body."

After reading, Claude is asked for four judgments. It is to sort the issue into one of three kinds, namely a bug report, a feature request or a question. It is to place the issue on a four-level priority scale running from critical through high and medium to low. It is also to propose labels and look for existing issues that the new one repeats. When the issue appears to be a duplicate, the prompt directs Claude to post a comment that mentions the original issue.

The script `./scripts/gh.sh` supplies the GitHub access for this work. Its `issue view [number]` form opens the issue, `search issues "query"` finds similar ones, and `label list` reveals the labels available.